Someone working in Claude who needs an answer from their Ontra data can ask for it there, without moving to another application. The same holds for other AI tools, since the capability is not described as limited to Claude. What makes this possible is the Ontra MCP Server, offered through the Ontra plugin in the Claude marketplace, whose listing carries the line "Query your Ontra data directly from any AI tool".